The repository at a mapping startup has grown, and its build engineer decides to give the security scan more time by raising the job's time limit. She asks whether that single edit is enough when the scan signs in to AWS.

It is not. In a Claude Security plugin GitHub Actions job on Amazon Bedrock, the temporary AWS credentials stay valid for `role-duration-seconds`, an input of the `aws-actions/configure-aws-credentials@v4` step, and a scan that runs longer than that fails. The credentials also remain valid for that whole period even if the job ends sooner.

Three settings therefore move together. After changing `timeout-minutes`, she matches `role-duration-seconds` to it, and she keeps the IAM role's maximum session duration at least as long. The samples start from 14400 seconds with a 4-hour maximum, or 21600 seconds with a 6-hour maximum for the scheduled workflow.